Container expiration is a common issue in programmatic tool calling, the Claude API feature where Claude's script calls your tools from a code execution container (`code_execution_20260120` or later). The script gives up on a pending tool result after roughly 4 minutes. The paused response carries an `expires_at` timestamp, but that moment comes after the call has already timed out, so it is the wrong value to schedule against. Answer every programmatic call as soon as you can, and consider making slow tools execute faster.